**400 error after adding web search to my Bedrock session's tool config. Bug?**

That's expected behavior. Claude Managed Agents on Amazon Bedrock doesn't support the `web_search` tool, and `web_fetch` isn't supported there either. When you call the beta Update Session endpoint (`POST /anthropic/v1/sessions/{session_id}`) with a replacement list in `agent.tools`, any `configs` entry that names either of those two tools makes the request fail with a 400 error. Remove the `web_search` or `web_fetch` entry from `configs` and send the update again. Keep in mind that `agent.tools` replaces the whole tool list, so the corrected array should hold every tool you want the session to have, and the session must not be running during the update.